Among Claude 5-series Opus, Sonnet and Haiku models, seven support structured outputs, the stable Claude Platform feature under which the response follows a JSON schema from the request. Opus contributes `claude-opus-5-6`, `claude-opus-5-5` and `claude-opus-5`. Sonnet contributes `claude-sonnet-5-6`, `claude-sonnet-5-5` and `claude-sonnet-5`. Haiku has a single 5-series entry, `claude-haiku-5-5`.